**Closing the subagent review gap in Claude Code**

Before June 15, 2026, a Claude Code subagent had a way to request a blocked action with no review taking place. Release 2.1.178 shut that opening by adding a check at launch time: the request to start a subagent was assessed first, ahead of the launch itself. The check applies in auto mode, and the auto mode classifier performs it.